**Briefing: skills for Claude agents in Notion**

*Context.* Notion's External Agents feature, built on Anthropic's Claude Managed Agents, lets customers run Claude agents in their workspace. In a Q&A with Anthropic, Notion product manager Eric Liu explained why skills are a large part of the product.

*What a skill is for.* In Liu's view, a skill concerns how an agent does something more than whether the agent can do it. Knowing how to make a PowerPoint is not the point. The skill captures a preference, which he phrased as: "Hey, this is our flavor of PowerPoint. This is how we like it written."

*Where skills come from.* Liu described three origins:

- **Preloaded skills.** Notion preloaded Claude's publicly available skills for making PowerPoints, PDFs and docs.
- **The marketplace.** Notion has a whole marketplace of skills within the product.
- **Users' own skills.** People can bring in their own skills for their own Claude agent.

*How skills stay current.* According to Liu, a lot of these skills are "basically auto-maintained." Two events prompt an update: a merged pull request or a completed task. Once either happens, Claude identifies the lessons the agent can learn and feeds them back into the skills as updates. Liu applied this description to many of the skills and did not claim it for all of them.